**Q: Can I watch `updated_at` on a Claude API telemetry destination to see when spans were last delivered?**

No, that field tracks something else. On a telemetry destination in the Claude API (beta), `updated_at` is the time of the last change to the destination's configuration or state, where state means whether it is enabled or disabled. Delivery results live in `delivery_health`, and changes to `delivery_health` leave `updated_at` as it was.

To see recent delivery activity, read `delivery_health.traces`, which includes `last_success_at` and `last_error_at`. Use `updated_at` to find out when the destination's configuration or state last changed, keeping in mind that adding or removing a single workspace on its list doesn't move the timestamp.